**Questions and answers about the run notes of the Claude Code Migration Kit**

*What is RUN-NOTES.md?*
It is a file in the GitHub repository anthropics/code-migration-kit-with-claude-code that documents the test runs used to dogfood the kit's prompts and scripts before publication. It calls itself "the receipts: what ran, what broke, what changed because of it."

*Do the notes admit to shortcuts?*
Yes. Run 1, the port of toml 0.10.2 from Python to TypeScript, left out Step 3's pass of two adversarial reviewers per file to save budget, keeping only the implementer, in-loop tsc and parity. The notes warn that a production run must not do this. A cross-file type conflict that reviewers would have caught reached the compile step, where tsc made it a cheap fix of seconds, although it would be expensive in a cargo-class target. The notes treat this as the run's strongest evidence that review earns its cost.

*What does BUG(port) mean?*
The marker labels a defect of the original program that the port reproduces deliberately. In Run 1 the quarantined native translator independently noticed 2 upstream behaviors in the Python toml library, invalid TOML emitted near control characters and a crash on a leading control character. Both were classified as defects for porting purposes. The ruling, now rulebook amendment A2.1, is to reproduce the behavior bug-for-bug, mark it BUG(port) and fix it only post-parity.

*Did such markers appear in the next run?*
Run 2, which ported tinyexpr from C to Rust, ended with 1 BUG(port) marker and 23 TODO(port) markers, every one accounted for. That port passed 11/11 translated integration tests and 4,930/4,930 on the re-run C smoke suite, with zero inherited failures.